A school's curriculum coordinator, Marcus, has twenty teachers' email addresses in a spreadsheet and wants all of them working from his lesson-planning materials in Claude. He would rather not type each name.

On Team and Enterprise plans with project sharing enabled, he can add members to his private classic project. He clicks "Share" to the right of the project name. In the window that appears, people from his organization can be added by name or email address. To add many at once, he copies the list of addresses and pastes it into the Add people or groups field. Then he selects a permission level: "Can view" or "Can edit". The teachers receive the project and its knowledge base, but Marcus's own chats in the project remain private unless he chooses to share them.